Diego volunteers for a hobbyist club and is writing a Zoom bot that greets the group and prints who said what in the message panel.

The Zoom plugin's architecture guide has a chat example for the Zoom Windows Meeting SDK that does both. A listener reads each incoming message in `onChatMsgNotification`, taking the name from `GetSenderDisplayName()` and the text from `GetContent()`, and prints them through `std::wcout`:

```cpp
class ChatEventListener : public IMeetingChatCtrlEvent {
    void onChatMsgNotification(IChatMsgInfo* chatMsg) override {
        std::wcout << L"[CHAT] From: " << chatMsg->GetSenderDisplayName()
                   << L", Message: " << chatMsg->GetContent() << std::endl;
    }
};
```

The app then gets the chat controller from the meeting service, registers the listener, and sends a greeting:

```cpp
IMeetingChatController* chatCtrl = meetingService->GetMeetingChatController();
chatCtrl->SetEvent(new ChatEventListener());
chatCtrl->SendChatTo(L"everyone", L"Hello from bot!");
```

Both arguments carry the `L` prefix because `SendChatTo` takes wide strings of type `const wchar_t*`.